The team behind an internal IT help desk is sketching every way its backend will talk to a running agent: relay an employee's question, stop the agent, approve a risky step, return a lookup result. They want to know what Claude Managed Agents lets a client send. A session takes six client event types at `POST /v1/sessions/{id}/events`:

- `user.message` carries a user message.
- `user.interrupt` interrupts the agent while it runs.
- `user.tool_confirmation` approves or denies a tool call paused for approval.
- `user.custom_tool_result` supplies the result of a custom tool call.
- `user.define_outcome` starts a rubric-graded iterate loop.
- `system.message` appends privileged system-level context for this turn and all later ones, on supported models only.

The first four types cover the help desk's four needs. In Python, all six go through `client.beta.sessions.events.send(session.id, events=[...])`.